**Adding Google Drive folders to a Cowork project**

*Can my Cowork project use a Google Drive folder, and does that download everything to my machine?*

It can, under three conditions: your organization deploys Claude Desktop with its own model provider, has turned on the project coordinator, and has set up the Google Drive connector. For a project on your computer, open **Context** on the project's page, select **+**, and choose **Add a Google Drive folder** or **Add a Google Drive file**. A folder can also be added while you create the project.

The project doesn't hold a copy. It keeps a link to each folder or file, and Claude opens them with Google Drive.